The font verification process of the Pitch Agent pitch-deck skill, in Anthropic's anthropics/financial-services GitHub repository, has four steps for PowerPoint slides. First, identify all text boxes at the same hierarchy level. Second, check the font size of each box. Third, if any box differs, adjust all of them to match. Fourth, when choosing the shared size, default to the larger one if the content fits, and otherwise use the smaller size consistently.